**Q: I assume we have to track down the Claude for Nonprofits plugin and install it ourselves after we're verified?**

No. Anthropic says the Claude for Nonprofits plugin comes installed for every verified nonprofit, so the first step for a verified organization is to give Claude its context. From there, staff use the plugin's ready-made skills, which cover four areas: marketing, hiring, fundraising, and donor relations. A skill handles a particular kind of task, such as writing a job post or drafting a proposal. Organizations with up to 150 seats verify their nonprofit status with Goodstack, and larger organizations can get help from Anthropic's team.